A customer-managed encryption key (CMEK) is a key that a customer holds in AWS KMS, Google Cloud KMS, or Azure Key Vault and that Anthropic uses to encrypt certain data that Claude stores at rest. Disabling the key cuts off decryption. Within about an hour of the customer disabling it, Anthropic can no longer decrypt the data that the key protects.